One person can turn up twice in a Salesforce email search: once as a `Contact` and once as the old `Lead` row, which persists after conversion. Skipping leads altogether would miss people who were never converted and exist only as a `Lead`. Anthropic's `crm-autopilot` skill (small-business plugin) therefore looks in both objects by email and restricts the Lead search to unconverted records with the condition `IsConverted = false`.